# Briefing: Connector Coverage in Anthropic's Operations Plugin

**Subject.** The Operations plugin in Anthropic's `knowledge-work-plugins` repository helps with vendor management, process documentation, change management, capacity planning, compliance tracking and resource planning. Its commands, such as `/vendor-review` and `/status-report`, work standalone when the user provides context and details, and they can also draw on tools connected through MCP servers.

**Categories.** Connected tools are grouped into eight categories. Each has a placeholder, a name starting with `~~` that plugin files use for the tool the user connects. The full set is `~~calendar`, `~~chat`, `~~email`, `~~ITSM` (service management), `~~knowledge base`, `~~project tracker`, `~~procurement` and `~~office suite`.

**The category with no included server.** Seven of the eight categories come with at least one included MCP server. The exception is `~~procurement`. For that category the plugin's `CONNECTORS.md` names three products that a user can connect: Coupa, SAP Ariba and Zip.

**The category with no listed alternatives.** Email is the reverse case. The plugin includes both a Gmail server and a Microsoft 365 server for `~~email`, and it names no other options.

**Office documents.** Microsoft 365 is also the included server for `~~office suite`, which makes it an included server in two categories. Google Workspace is the other option listed for the office suite. A team on Google products finds Gmail among the included email servers but finds Google Workspace among the alternatives for its office suite.